Setting up a subscription plan, creating a subscription and cancelling one are the tasks named by three PayPal tools for AI assistants. In that order they are `create_subscription_plan`, `create_subscription` and `cancel_subscription`. The Claude marketplace shows them at the end of the tool list for the PayPal MCP server, the Model Context Protocol connector with the tagline "Access PayPal payments platform."